**The field is called `subject_prefix`, so surely it always matches anything that starts with my value? I need an AWS federation rule for the Claude API that accepts one identity only.**

The name is misleading you. In a Workload Identity Federation rule, it is a trailing `*` that turns `subject_prefix` into a prefix match, so leave it off and supply the whole identity. For a workload running as an IAM role, that means the full role ARN, which keeps other roles in the account from matching:

```
subject_prefix: "arn:aws:iam::<account>:role/<role-name>"
```

For an EKS pod that authenticates with a Kubernetes projected service-account token, pin both the namespace and the service account name, with no `*` after `system:serviceaccount:`:

```
subject_prefix: "system:serviceaccount:<namespace>:<name>"
```

A pod using service account `inference-worker` in namespace `inference` would therefore use `system:serviceaccount:inference:inference-worker`.